# Design note: the life of an API token on a Claude Code scheduled task

Claude Code cloud scheduled tasks (formerly routines) are saved prompts that run in the cloud when a trigger matches. They are in research preview on Pro, Max, Ultra, Team and Enterprise plans, and the API surface may change. An API trigger lets an HTTP POST start the task, authenticated with a bearer token. Every task has a token of its own, and that token can trigger only that task.

**Issuance.** A token comes from one of two places. Choosing **API** while creating a task, including on the full-page **New scheduled task** form, opens an **API token** dialog after **Create** is clicked. For an existing task, open it at claude.ai/code/routines, choose **Edit** from the menu beside its name, click **+** in the **Trigger** row, select **API**, copy the **Fire URL** and click **Generate token**. The trigger works from the moment of generation, without **Save changes**.

**Storage.** Both routes show the token a single time, and it can't be retrieved afterward. Copy it at once into secure storage, such as an alerting tool's secret store.

**Rotation.** In the API trigger's panel of the **Edit scheduled task** dialog, **Regenerate** invalidates the previous token and displays the new one once. The change is immediate, so callers still sending the old token stop working until they are updated.

**Revocation.** **Delete token**, the trash icon next to **Regenerate**, turns off API access and removes the API trigger, also immediately.

**Contrast with other triggers.** Triggers can be added or removed at any time in the **Trigger** row. On a task with two or more, a schedule or GitHub event trigger goes away only after clicking its trash icon and then **Save changes**, whereas deleting the token is how an API trigger is removed.